An electric-vehicle charging network is opening a western region with its own status server. Claude's stored token already works on the eastern server, and the developer wants it on both.

In the Claude Tag API, a beta for Claude Enterprise organizations only, this is an update: `POST /credentials/{credential_id}` under the Bundle's URL. Two rules shape the body. A sent `allowed_hosts` or `path_prefixes` replaces the whole list, so the eastern host must appear again. An update that lets the credential match new requests must also carry the secret in `auth`, or it returns `400` with `credential_auth_required`.

For a `bearer` credential, which adds HTTP headers:

```json
{
  "allowed_hosts": ["east.example.com", "west.example.com"],
  "auth": {
    "type": "bearer",
    "headers": [{"name": "Authorization", "value": "Bearer YOUR_TOKEN"}]
  }
}
```

The secret sent here replaces the stored one.